**Q: Claude just ran a shell command in Cowork without asking me. A coworker says Chat prompts her for every command. Is something misconfigured in our Claude for Government setup?**

Probably not, since both behaviors can be normal. In Chat and Cowork, shell commands run without a prompt by default because they execute inside the sandbox, a dedicated local virtual machine. Your coworker may be on an older build: in Chat on Claude Desktop versions earlier than 2.110.0, every shell command prompts regardless.

Web page fetches in Chat and Cowork also run without a prompt, but they are checked against the egress allowlist set in **Allowed network hosts**. Administrators who want prompts can turn on **Require approval for each command** or **Require approval for each fetch**.